**Is there a lazy but safe rule for choosing what to put in a compaction request, so I don't have to inspect roles at the boundary?**

Yes: reuse exactly the `messages` of a request you already sent. The turns you keep after the compaction block then start with Claude's reply to that request.

This sidesteps a merge problem in Claude API compaction (beta header `compact-2026-09-04`). The first kept message must have a different role from the last summarized message, and it can't be a mid-conversation `role: "system"` message. If it breaks either rule, the API merges it into the last summarized message, which violates the conditions for kept thinking on models with preserved thinking, such as `claude-sonnet-5-6`. Reusing a sent request's `messages` is one way to get the boundary right, not the only one.